# How to get an Excel file out of a custom Claude skill (Python SDK)

These steps follow the Claude Cookbook notebook "Building custom Skills for Claude" (October 15, 2025). They assume an `Anthropic` client named `client`, an uploaded custom skill whose ID is in `modeling_skill_id`, a request for a workbook in `dcf_test_prompt`, and an `OUTPUT_DIR` folder. `MODEL` defaults to `claude-sonnet-5-5` in the notebook.

**1. List two skills in the container.** Pair your own skill (`"type": "custom"`) with Anthropic's pre-built `xlsx` skill (`"type": "anthropic"`) in a single request.

**2. Send the request through the beta Messages method**, with the code execution tool and three beta flags:

```python
response = client.beta.messages.create(
    model=MODEL,
    max_tokens=4096,
    container={
        "skills": [
            {"type": "custom", "skill_id": modeling_skill_id, "version": "latest"},
            {"type": "anthropic", "skill_id": "xlsx", "version": "latest"},
        ]
    },
    tools=[{"type": "code_execution_20250825", "name": "code_execution"}],
    messages=[{"role": "user", "content": dcf_test_prompt}],
    betas=[
        "code-execution-2025-08-25",
        "files-api-2025-04-14",
        "skills-2025-10-02",
    ],
)
```

**3. Allow time for the call.** The notebook warns that generating a complex financial model, such as a full discounted cash flow (DCF) workbook, may take 1-2 minutes.

**4. Download whatever was produced.** The three functions below are imported from the notebook's own `file_utils` module. The download runs only when the response contains file IDs:

```python
from file_utils import download_all_files, extract_file_ids, print_download_summary

file_ids = extract_file_ids(response)
if file_ids:
    results = download_all_files(
        client, response, output_dir=str(OUTPUT_DIR), prefix="dcf_model_"
    )
    print_download_summary(results)
```